# Troubleshooting: Entries Remain After the Harness Was Fixed

**Applies to:** Claude API evals on models with preserved thinking, such as Claude Fable 5.2 and Claude Mythos 5.1, where a `thinking` block's `signature` records both the conversation and the model that produced it.

**Symptom.** You removed the code that edited earlier turns and ran Arm 3 of the three-arm protocol, the validation experiment for a preserved-thinking migration. Arm 3 is the fixed harness evaluated with `drop_block` set, so blocks that fail a check are dropped and reported in `input_transformations`. The recorded responses still contain entries.

**First step: sort the entries by kind.** Two separate checks are involved.

1. `prefix_binding_mismatch` entries mean that the conversation you sent differs from the one recorded in the block's signature.
2. Model-check entries come from the check that decides whether the current model can read the block at all. They relate to switching models in the middle of a conversation.

**If only model-check entries remain.** They are counted separately and fall outside the zero-mismatch target. Keep them in their own tally. Arm 3 has met the mismatch half of its goal.

**If `prefix_binding_mismatch` entries remain.** Arm 3 has missed its target, which is none of these entries on the test slice. Look for a remaining edit to content already sent, such as a re-rendered system prompt or old tool results trimmed later.

**Second step: check the score.** Clearing the mismatches is one of two requirements. The Arm 3 eval score must also be within noise of Arm 1, the score of the original harness.

**A zero that proves nothing.** A slice that never replays a thinking block also shows no mismatches, so confirm that the conversations replay thinking.